Granting `roles/claude.viewer` on Claude Models on Google Cloud (Anthropic managed) lets the holder download file content as well as see file metadata. The same is true of `roles/claude.user` and `roles/claude.admin`. A single IAM permission stands behind both the download route `GET /v1/files/{file_id}/content` and the metadata route `GET /v1/files/{file_id}`, and its name is `files.get`.